**Q: I've run a bunch of sessions with the claude-quickstarts docker-memory demo and I have Docker volumes piling up. I assume those are mine to clean up?**

They are. In this demo `/workspace` is the only path that persists, and it is stored on a per-session Docker volume named `shs-mem-ws-<session_id>`. Containers run with `--rm`, but these volumes are never removed automatically. Once a session is dead, delete its volume yourself, substituting the session's ID:

```sh
docker volume rm shs-mem-ws-<session_id>
```

The agent's memories are kept by the server in the memory store, separately from this workspace volume.